**Q: Which Claude Tag API error codes relate to API keys, things not being enabled, or restricted configuration? I'm building a lookup table.**

The beta Claude Tag API includes five such codes, each the `error_code` value of its own error-details object:

| `error_code` | Object |
|---|---|
| `api_key_scope_missing` | `BetaAPIKeyScopeMissingErrorDetails` |
| `organization_level_scoped_api_key_required` | `BetaOrganizationLevelScopedAPIKeyRequiredErrorDetails` |
| `claude_tag_credentials_not_enabled` | `BetaClaudeTagCredentialsNotEnabledErrorDetails` |
| `claude_tag_writes_not_enabled` | `BetaClaudeTagWritesNotEnabledErrorDetails` |
| `compliance_configuration_restricted` | `BetaComplianceConfigurationRestrictedErrorDetails` |

These five are not the API's full set of error codes. It also defines codes about bundles, plugins and domains, among them `bundle_limit_exceeded`, `plugin_limit_exceeded` and `domain_read_only`.